`aws-external-anthropic:RegisterKey` is the IAM permission for adding a key during customer-managed encryption key (CMEK) setup on Claude Platform on AWS. It belongs on the IAM principal that you sign in with. That same principal needs `aws-external-anthropic:AssumeConsole` for the sign-in itself, and it needs both `aws-external-anthropic:ListKeys` and `aws-external-anthropic:GetKey` to view keys.